A restaurant franchise group's developer plans to store one secret for a tool that logs managers out of Claude after a device theft. The group has four linked Claude Enterprise (claude.ai) organizations.

The design needs four secrets. An Admin API key with the `write:members` scope works only in the organization it was created in, and that organization's primary owner is the one who creates it. The tool should choose the key that matches the manager's organization before it calls the beta endpoint `POST /v1/organizations/users/{user_id}/sign_out`.

Because theft reports arrive with an email address and not a member ID, each key should also have `read:members`. That lets the same key look the person up with the `email` filter on `GET /v1/organizations/users`. The keys should be created before they are needed, so that they already exist when an incident starts.